`User-Agent`, `Content-Type`, and `Accept-Encoding` have fixed values on every Inference hooks request that Anthropic sends to a Claude Enterprise organization's AI security server, the HTTPS service that returns verdicts:

```
Content-Type: application/json
User-Agent: anthropic-dlp/1
Accept-Encoding: identity
```

Alongside these three, each request includes any custom request headers that the organization's administrator configured.